**Q: My Claude calls on Bedrock are failing. It's Anthropic's model, so do I open a ticket with Anthropic?**

Take it to AWS. Support for Claude in Amazon Bedrock, which serves the Messages API on the `bedrock-mantle` endpoint, comes from AWS Support or your AWS account team. The service runs on AWS-managed infrastructure, and Anthropic personnel have no access to the inference infrastructure.

Put two things in your request: your AWS account ID, and the `request-id` from any API responses that failed. If several calls failed, collect the `request-id` from each of them before you write in.